In a web project built with Vite, Webpack or a similar bundler, joining a custom Zoom video session takes three calls: create a client, initialize it with `'en-US'`, `'Global'` and `{ patchJsMedia: true }`, then join with a topic, signature, user name and password.

```javascript
import ZoomVideo from '@zoom/videosdk';

const client = ZoomVideo.createClient();
await client.init('en-US', 'Global', { patchJsMedia: true });
await client.join(topic, signature, userName, password);
```

The `ZoomVideo` object comes from the Zoom Video SDK's npm package, `@zoom/videosdk`, as shown in the quick start of the partner-built Zoom plugin's `build-zoom-video-sdk-app` skill.